**Q: Where can I find out who Anthropic's subprocessors are?**

Anthropic publishes a current list of its subprocessors at trust.anthropic.com. Subprocessors are the third parties that a vendor engages to process data on its behalf. Anthropic points CIOs and IT leaders evaluating Claude Science to this address in the Claude Science product guide's FAQ.

The published list is updated as it changes. A copy saved earlier may therefore differ from the live version, and trust.anthropic.com is the place to check for the current names.